**Q: I'm brand new to Ploy and just found its plugin for Claude. Where can I read the docs, and who do I write to if I get stuck?**

Ploy's documentation is at https://docs.ploy.ai/, and its support address is support@ploy.ai. Both appear under "More Info" on Ploy's listing in the Claude marketplace. Ploy is the AI marketing platform that the listing describes as a way to build and improve your site, grow traffic, and turn more visitors into customers from within Claude. As a newcomer, keep in mind that the listing asks you to connect your Ploy account to get started.